`CLAUDE_RUNNER_WORK_ORDER_FILE` gives the `spawn-runner` hook the path of a temp file containing the signed work-order JWT. It applies to on-demand runners in Claude Code self-hosted environments (public beta on Team and Enterprise plans). The orchestrator deletes the file after the hook exits, so the hook must copy the JWT into the workload, for example as a Kubernetes Secret on the spawned Job, instead of passing the path. Never log the contents. The new runner registers with the work order in place of the environment secret: point `--environment-secret-file` at a file containing the JWT, or set `SELF_HOSTED_RUNNER_ENVIRONMENT_SECRET` to its value.